An error awaits Rust code that sets a large `max_tokens` value and sends the request without streaming: the Anthropic Rust SDK (beta) requires such replies to be streamed. A report generator using `max_tokens(64_000)` is a case for streaming. The fix does not force the program to handle individual events. It opens the stream with `create_stream()`, chains `accumulate()` so the message gets built, skips the event loop and awaits `final_message()`.

```rust
let stream = client.messages().create_stream(params).accumulate().await?;
let message = stream.final_message().await?;
```